**Two ways to produce a new chaos experiment with Claude**

A user who needs a new chaos experiment can describe it in plain language and have Claude draft it, or can have Claude create it from one of the user's own templates. Finding and reading designs that already exist is possible too, as is starting a run or cancelling one. Each of these operations is provided by the Steadybit connector, which connects Claude to the user's Steadybit tenant.